A telemetry destination in the Claude API whose `workspaces.type` is `all` has no workspace list. Because there is no list to add to, the beta Add a Telemetry Destination Workspace endpoint returns a 400 response when it is called for such a destination. The way to change which workspaces an `all` destination covers is to update the destination's `workspaces`.